# On-Call Runbook: Claude API Exceptions in a Python Service

This runbook lists the exceptions that the Anthropic Python SDK raises from `client.messages.create()`, what each one means, and where to look first.

| Exception | Meaning | First check |
|---|---|---|
| `anthropic.BadRequestError` | The request is bad | Read the explanation in `e.message` |
| `anthropic.AuthenticationError` | The API key is invalid | Confirm which key the service loaded |
| `anthropic.PermissionDeniedError` | The API key lacks required permissions | Compare the key's permissions with what the request needs |
| `anthropic.NotFoundError` | The model or endpoint is invalid | Check the `model` string and the endpoint |
| `anthropic.RateLimitError` | The service is rate limited | Read the `retry-after` header |
| `anthropic.APIStatusError` | A status that no earlier handler caught | Look at `e.status_code` |
| `anthropic.APIConnectionError` | A network error | Check the internet connection |

The two credential rows call for different responses. One says the key itself is no good, and the other says the key is missing a permission.

Two rows carry data that the handler should extract:

```python
try:
    response = client.messages.create(...)
except anthropic.RateLimitError as e:
    retry_after = int(e.response.headers.get("retry-after", "60"))
    print(f"Rate limited. Retry after {retry_after}s.")
except anthropic.APIStatusError as e:
    if e.status_code >= 500:
        print(f"Server error ({e.status_code}). Retry later.")
    else:
        print(f"API error: {e.message}")
```

For a rate limit, `e.response` is the HTTP response, and `retry-after` holds the wait in seconds. When the header is missing, the `"60"` default yields a one-minute wait.

`APIStatusError` is the general handler, so it sits below the specific ones such as `RateLimitError`. A status of 500 or higher points to a server error, and the action is to retry later. For any other status, report the API error text from `e.message`.